**Six error codes for beta web search results**

Six codes can describe an error result from the web search tool in the Claude API's beta Messages endpoint. Two have names that concern size, `query_too_long` and `request_too_large`. Two have names that concern usage volume, `max_uses_exceeded` and `too_many_requests`. The remaining pair is `invalid_tool_input` and `unavailable`. A program that branches on web search errors can match against these strings, which together form the type `BetaWebSearchToolResultErrorCode`.